Halfway through a long chat about a lesson plan, a high school chemistry teacher decides he wants a different model to handle the rest. His usual habit is to open a fresh chat with the other model and paste in everything discussed so far.

Claude doesn't require starting over. The model in a Claude chat can be changed at any point in the conversation, and the change applies starting with Claude's next response. He clicks the model name next to the send button, selects the model he wants, such as Claude Sonnet 5.5, and sends his next message. The reply to that message comes from the newly chosen model, within the same chat.